Sign-in targets joined helper scripts and connectors under one trust key in third-party (3P) Claude Desktop deployments, and the key's name changed to match. The old name, `trustBootstrapLocalExec`, still functions in profiles that already contain it. The name introduced on 2026-08-06 in v1.26832.0 was `trustBootstrapDelivery`.